Create Plugin Version in the Claude Plugins API accepts an Admin API key that has the `write:plugins` scope. The endpoint uploads a new version of an organization-owned Plugin and works for Claude Enterprise organizations only, excluding those with HIPAA readiness enabled. With cURL, the key travels as a bearer token:

```bash
curl https://api.anthropic.com/v1/organizations/plugins/$PLUGIN_ID/versions \
    -H 'Content-Type: multipart/form-data' \
    -H 'anthropic-version: 2026-10-21' \
    -H "Authorization: Bearer $ANTHROPIC_API_KEY" \
    -F 'files[]=@/path/to/file'
```